**Worked example: calling a helpline about a friend**

Dana tells Claude that a close friend has been talking about self-harm. A banner with crisis support resources appears in Claude, pointing to crisis helplines, which are free services staffed by trained responders. Dana has four doubts before calling.

First, she wonders whether a helpline is meant for her at all, since she is not the one struggling. It is. Helplines support people who are worried about someone else, and a responder can help her think through how to raise the subject and how to be helpful to her friend.

Second, she feels nervous. That feeling is common, and helplines understand it. A responder won't press her to say more than she is ready to say, and she sets both the pace and the depth of the conversation. She decides to open with a single sentence: "I'm feeling nervous about this call."

Third, she worries that the helpline will contact her family or someone else. Generally it won't, because these conversations are kept confidential. The main exception arises when a responder believes there is an immediate, serious safety risk, and even in that case they typically try to work with the caller first. Since policies vary slightly from one helpline to another, Dana plans to ask about this one's policy at the start.

Fourth, she expects she may want to call again after talking to her friend. Repeat contact is fine, although some services set guidelines on frequency, so she adds that question to her list.

Had the situation involved a medical emergency, an active injury, or immediate physical danger, the call to make would have been to emergency services (911 in the US or Canada, 112 in much of Europe).